`2026-10-21` is the value that this version of Anthropic's Rust SDK, the beta `anthropic` crate, sends to the Claude API with its requests. The date-shaped string is the API version, something that all Claude API requests use. A call such as `client.messages().create(params)` made through this SDK version therefore runs against API version `2026-10-21`.